A language-tutoring startup gives every learner a container of long-term notes for its agent. A developer is sketching an admin panel and needs to decide which buttons it can offer: add a container, view one, edit it, browse them all, retire one, remove one.

Those containers are memory stores in Claude Managed Agents, a beta feature that lets an agent carry information across sessions. Stores support six operations: `create`, `retrieve`, `update`, `list`, `archive`, and `delete`. They map directly onto the planned buttons.

Three of them have behavior the panel should reflect. `list` leaves out archived stores unless `include_archived` is `true`. `archive` makes a store read-only, blocks it from being attached to new sessions, and cannot be reversed, so the panel cannot have an unarchive button. `delete` permanently removes the store together with all of its memories and versions.